**Q: I open Claude Code a dozen times a day from the same terminal and I'm tired of typing the screen reader flag. Is there an env var? I switch between Zsh and PowerShell.**

There is. Set `CLAUDE_AX_SCREEN_READER` to `1`, and sessions started from that shell use screen reader mode, the plain linear text output meant for tools such as VoiceOver and NVDA.

In Bash or Zsh:

```bash
export CLAUDE_AX_SCREEN_READER=1
```

In PowerShell:

```powershell
$env:CLAUDE_AX_SCREEN_READER = "1"
```

The variable covers only the shell where you set it. To keep it for future shells, add the matching line to your shell profile. Claude Code confirms this method at startup with `[Screen Reader Mode: on via env]`.